`agents.create` in Claude Managed Agents (in the Python SDK, `client.beta.agents.create`) produces an agent that is persistent, reusable and versioned. It is called once, during setup, and the ID that it returns is stored. Every later `sessions.create` call receives that stored ID. The create call does not belong in the request path.

```python
# Request path: agent_id and environment_id were stored during setup
session = client.beta.sessions.create(
    agent=agent_id,
    environment_id=environment_id,
    async_tools={"type": "enabled"},
)
```